**What the Receipts plugin sends to the model**

Receipts, the Claude Code plugin that generates a personal impact report, passes only a small summary to the model. The summary holds the user's name from `git config`, aggregate counts and project names. It includes no code, no conversation content and no names of tools or MCP servers. As a result, the list of services that the user has connected never leaves the machine.